The earned channels table in the Channel Selection Guide of the campaign-plan skill, from Anthropic's marketing plugin, has five entries. PR/media is best for awareness, credibility and launches, at high effort. Guest content is best for audience expansion, SEO (search engine optimization) and credibility, at medium effort. Influencer/partner work serves audience expansion and trust, at medium-high effort. Community serves awareness, trust and feedback, at medium effort. Reviews/ratings serve credibility, SEO and consideration, at low-medium effort.